**Briefing: jurisdiction caveats on four claim-chart templates**

*Subject:* `element-templates.md`, a reference file of the claim-chart skill in the Litigation Counsel plugin of Anthropic's claude-for-legal repository. Its element lists are baselines, and local law controls. CACI below means California's pattern jury instructions.

**Implied covenant of good faith and fair dealing** (Restatement (Second) of Contracts § 205; CACI 325). The baseline requires a contract, the plaintiff's full or substantial performance, occurrence of all conditions for the defendant's performance, unfair interference with the plaintiff's right to the contract's benefits, and harm. *Caveat:* the claim is recognized in most states, but in New York it is not an independent tort (limited to the insurance context). In California it requires a contract and is a cause of action distinct from breach of contract.

**Unjust enrichment / quantum meruit** (Restatement (Third) of Restitution and Unjust Enrichment). The plaintiff conferred a benefit, and the defendant accepted and kept it in circumstances that make retention without payment inequitable; some jurisdictions add the defendant's knowledge of the benefit. *Caveat:* elements and availability differ significantly. Some jurisdictions demand the absence of an adequate legal remedy, and some reject a standalone claim when a valid contract covers the same subject matter.

**Negligence** (Restatement (Second) of Torts §§ 281, 328A; CACI 400). Duty, breach, actual cause, proximate cause, and damages make up the list. *Caveat:* contributory and comparative negligence regimes affect how the chart works as a defense, and some jurisdictions require physical injury for emotional distress damages.

**Gross negligence / recklessness.** The elements are duty of care, an extreme departure from the standard of care, actual and proximate cause, and damages. *Caveat:* definitions vary meaningfully by jurisdiction. The claim is often relevant to defeating contractual limitations of liability and supporting punitive damages.